# Questions and answers: hooks in Claude Code self-hosted environments

Self-hosted environments run Claude Code cloud sessions on runners that you operate. They are in public beta on Team and Enterprise plans.

**When does the `command` hook run?**
It runs after checkout, on every session start and resume, replacing the runner's built-in child spawn. Its environment matches that of a wrapper script.

**Can the hook simply call `claude`?**
No. A PATH-resolved `claude` defeats version pinning. The hook should `exec` into `"$CLAUDE_RUNNER_CLAUDE_BIN"`, which is the runner's own binary.

**Why is my `command` hook never executed?**
Check whether the runner also has `--exec-path` set, because that flag takes precedence and the hook is then ignored. The hook is meant for keeping customization together in one hooks directory, and the flag is for a wrapper kept elsewhere.

**How do on-demand runners learn about a self-hosted Agent Proxy?**
The orchestrator, which boots a runner per session through the `spawn-runner` hook, is started with `--agent-proxy-url https://<proxy-host>:8443`. The hook gets `SELF_HOSTED_RUNNER_AGENT_PROXY_URL` and is responsible for setting it on each runner. In a new setup, the runner egress rule belongs in place before any runner starts.

**Which clock should `spawn-runner` use to check the work order's expiry?**
When verifying `exp` on the work-order JWT that the runner registers with, use `CLAUDE_RUNNER_ORDER_SERVER_TIME` instead of the local clock, which tolerates skew. The value comes from the HTTP `Date` header of the poll response and is empty when the gateway left that header out.

**Does `spawn-runner` know which repositories a session uses?**
Yes. `CLAUDE_RUNNER_REPO_SOURCES` lists every git source as a JSON array of `{url, revision}`. The first source appears in `CLAUDE_RUNNER_PRIMARY_REPO_URL`, useful for reaching a runner with that repository pre-warmed, and `CLAUDE_RUNNER_PRIMARY_REPO_REVISION` (branch, SHA, tag or full reference name). Absent values are empty.